No type switch is needed to find out whether a streamed Claude Managed Agents event is a paused tool call, or to get the event's identifier. Both pieces of data live on the union itself, `anthropic.BetaManagedAgentsStreamSessionEventsUnion`, as `EvaluatedPermission` and `ID`. Go code on the Anthropic SDK's beta API places the permission check at the top of the loop body, so every event passes through it before `AsAny()` sorts the event by kind.

```go
func pausedID(e anthropic.BetaManagedAgentsStreamSessionEventsUnion) (string, bool) {
    ask := e.EvaluatedPermission == anthropic.BetaManagedAgentsAgentEvaluatedPermissionAsk
    return e.ID, ask
}
```

`pausedID` is an application helper, called with `stream.Current()`.